A warehouse chatbot's back end sends a request to renew one retailer's Claude credentials and receives a `500`. The developer can't tell whether the renewal happened.

For Linked billing in Claude Platform OAuth (beta), this outcome means that the token refresh might have worked. The same applies to a network drop after the request went out and to any `5xx` except a `503` refusal (one with a `retry-after` header and top-level `"type": "error"`).

Send the refresh token once more, right away. `auth.claude.com` must receive the second request within 30 seconds of replacing the token. That moment is invisible to you, so count from when the first request was sent and leave time for arrival.

If the second request returns new tokens, store them and use only them. If it returns anything else, gets no answer, or can't go out in time, don't send the token again.